A real estate listing studio lets agents adjust tone, length and model in a settings panel. Its backend rebuilds every API call from the current settings. An agent changes them while a long neighborhood guide from `claude-sonnet-5` is paused, so the follow-up call no longer matches the first.

The guide runs on Resumable Messages, a beta enabled with the header `resumption-2026-10-08`, where a paused turn continues through a resuming request. The feature's request rules specify which fields can change across the requests of a turn. The developer therefore saves the request body when a turn starts, builds resuming requests from that copy, and lets a new setting through only after confirming that the rules allow its field to change.

A separate rule concerns `messages`: items from `incomplete_content`, the informational list that shows the unfinished block, must not be sent back there.